The model-specific data retention `400` error is one of two responses, along with `404`, that a test request gets while zero data retention (ZDR) access isn't on yet. The test is one request, sent through the Claude workspace for your ZDR-eligible customers to a model that your terms cover. Don't clear the error by turning on 30-day retention in that workspace. If the error continues, or if that workspace turns out to have standard data retention, contact your Anthropic account team.